Once the `mail` settings are in place and a self-hosted Claude Managed Agents server has been restarted, one question remains: have the servers picked the settings up? The startup log answers it. Before turning on risk detection, the feature that emails you about new high-risk sessions and paused agents, search that log for this text:

```text
risk detection digest email: on
```